**`ListenerConfig` and cron schedules in the email-agent demo**

`ListenerConfig` is the TypeScript interface that describes a listener (an event-driven script) in the email-agent demo from `anthropics/claude-agent-sdk-demos`. Its fields are `id`, `name`, an optional `description`, `enabled` and `event`; none of them holds a cron expression. For a `scheduled_time` listener, the schedule is handled by the scheduler implementation. The "Daily Morning Summary" example declares only its event and leaves `"0 9 * * *"` to the scheduler configuration.

```typescript
export const config: ListenerConfig = {
  id: "daily_summary",
  name: "Daily Morning Summary",
  enabled: true,
  event: "scheduled_time"
};

// Schedule this with cron: "0 9 * * *" in scheduler configuration
```